A call to `client.messages.countTokens` in the Claude API TypeScript SDK describes the request you are planning. Its `model` argument is the model ID, for example `"claude-opus-5-6"`. Its `messages` argument is the array of conversation turns, and `system` is the system prompt. You put `await` in front of it, exactly as you would for `client.messages.create`.

```typescript
const countResponse = await client.messages.countTokens({
  model: "claude-opus-5-6",
  messages: [{ role: "user", content: "What is the capital of France?" }],
  system: "Answer in one sentence.",
});
```